**Stopping Claude from resuming on its own after a remote tool**

Engineers at a robotics startup tell their administrator, Ingrid, that Claude sometimes ends its turn during a long remote tool call and later starts a new one without a message from them. The team would rather not work that way.

They are seeing background jobs, which Claude Desktop on 3P 19.28495.1 or later supports in Code sessions for tools of remote MCP servers that Claude Desktop connects. To turn them off, Ingrid sets `CLAUDE_CODE_DISABLE_MCP_TASKS` to `1` under `env` in Claude Code managed settings.

She needs care with how she adds it. New managed settings can replace the policy that Claude Desktop supplies, including the sandbox. Ingrid should follow Anthropic's procedure for adding a key to Claude Code managed settings instead of simply creating new settings that hold only this variable.